Tobias, a junior account manager, inherits a Slack channel where Claude posts a recurring summary that nobody reads anymore. The person who arranged it has moved to another department. Tobias assumes he must track her down or file a ticket with an administrator to stop it.

Neither step is necessary. The recurring post is a routine, the Claude Tag term for a scheduled or run-once task that Claude runs on its own. In Claude Tag, the second generation of the Claude app in Slack, anyone in the channel can ask Claude to list what's scheduled, disable a routine, or set up a new one. Tobias asks for the list, then asks Claude to disable the summary.

If he creates a replacement, it runs with the channel's access rather than his own. The old routine likewise used the channel's access, never its creator's.